**New, regression, escalating or ongoing**

Four labels sort the issues in a triage run: new, regression, escalating and ongoing, with rank decided by users affected. The issues being labeled are the unresolved ones seen in the chosen Sentry project during the last 24 hours. Before classification, the candidates with the highest impact get a closer look through representative events, stack traces, release context and trace context. These are the opening steps of every run of the Sentry triage agent, the Claude Managed Agents quickstart in anthropics/claude-quickstarts.